A sales-automation product shows each customer a list of connected accounts that its Claude Managed Agents can use. After an admin removes a whole group of stored logins at once, the backend receives a burst of notifications that the developer mistakes for duplicates.

The group is a vault, and each entry in it is a vault credential. Webhooks cover both levels. Vaults emit `vault.created`, `vault.archived` and `vault.deleted`. Credentials emit `vault_credential.created`, `vault_credential.archived` and `vault_credential.deleted`.

Credential archive and delete events fire for direct actions on a credential and also for actions taken through its vault. Deleting a vault produces `vault.deleted` plus one `vault_credential.deleted` per underlying credential, and archiving a vault leads to `vault_credential.archived`. The burst is expected, and the credential events alone can drive removals from the account list. True duplicates share the same top-level `id`.